To get a finished price list out of Claude, the developer at a 3D printing shop has been asking the agent to paste the whole CSV into its last reply, then cutting it out with string matching.

Claude Managed Agents (beta) has a file route for this. Deliverables from an outcome, a goal graded against a rubric, use the standard session-outputs mechanism. The agent writes its files to `/mnt/session/outputs/`. Once the session is idle, the client fetches them through the Files API with `scope_id=session.id`. Listing them with `files.list` and `scope_id` needs the `managed-agents-2026-04-01` header.

Wait for idle rather than for a grading event, because the session keeps running after a `needs_revision` result. The sandbox type also matters: self-hosted sandboxes have no `/mnt/session/outputs/` directory, so if the shop moves its sessions onto one, the agent can't deliver the price list by this path.